A release engineer gave Claude a read-only GitLab token but still wants pushes to update the company's plugins. During setup, a message titled "Finish webhook setup in GitLab" appears.

Claude shows it when the token for a GitLab-synced plugin marketplace (beta, Team and Enterprise plans) can't manage webhooks. It contains a Webhook URL and a token that is displayed only once, so he should finish before closing it.

1. In the GitLab project, open Settings > Webhooks and add a webhook with that URL.
2. If the message shows a Secret token, paste it into GitLab's Secret token field. If it shows a Signing token (gitlab.com and self-managed versions 19.1 or later), select "Generate signing token" and replace the generated value with Claude's.
3. Enable Push events and save.
4. Optionally, run Test > Push events and confirm that GitLab reports HTTP 200.